A team that wants an agent to start sessions on a cron schedule can do so from the Claude API, from Claude Platform on AWS, or from Claude Models on Google Cloud (Anthropic managed). On all three, the capability is offered as a beta. It belongs to Managed Agents, is named scheduled deployments, and uses the beta header value `managed-agents-2026-04-01`.